For Claude Managed Agents on Amazon Bedrock (`platform = "bedrock"`), the Anthropic Terraform provider gets credentials from `aws_profile` or from the AWS default credential chain. Two credential problems halt a run. One is credentials that belong to a different AWS account. The other comes from the fact that an Amazon Bedrock API key isn't accepted by Claude Managed Agents: the provider refuses to continue while `AWS_BEARER_TOKEN_BEDROCK` is set, so unset that variable first.